**Which workspace settings can reference a bucket we own, and do I need a separate API call to clear each?**

Two fields can reference it under Enterprise Frontier Safeguards (EFS, in beta): `inference_data_privacy.safeguards_storage` and `inference_data_privacy.transcripts_storage`. To detach the bucket through the Claude Admin API, set each field that names it to `{"type": "internal"}`. One update can carry both, as in this Python SDK call:

```python
client = anthropic.Anthropic()

workspace = client.beta.organization.workspaces.update(
    "wrkspc_01JwQvzr7rXLA5AGx3HKfFUJ",
    inference_data_privacy={
        "safeguards_storage": {"type": "internal"},
        "transcripts_storage": {"type": "internal"},
        "human_review": {"type": "enabled"},
    },
    betas=["efs-2026-10-01"],
)
```

An internal `safeguards_storage` takes the workspace off EFS. The call also enables `human_review`, since Anthropic might refuse a detach that leaves Anthropic Human Review off.